# Help desk thread: "I can't open the Claude Console, and my call was refused"

*A developer and a platform administrator, about Claude Models on Google Cloud (Anthropic managed).*

**Developer:** My first API call came back with a permission error. I also tried the Claude Console and couldn't get in.

**Administrator:** Those are separate matters. For the call, I check two things on the project you're calling: that `claude.googleapis.com` is enabled, and that the caller has `roles/claude.user` or `roles/claude.admin`. Your service account had neither role, so I granted one:

```bash
gcloud projects add-iam-policy-binding my-project-id \
  --member="serviceAccount:my-app@my-project-id.iam.gserviceaccount.com" \
  --role="roles/claude.user"
```

A new grant, like a newly enabled service, can take a moment to apply.

**Developer:** Is that service the only one the project needs?

**Administrator:** There are two, each enabled once per calling project. `claude.googleapis.com` serves the API and defines the IAM permissions, and calls fail without it. `anthropic-managed-claude.cloudpartnerservices.goog` attributes the project's usage to our Marketplace subscription.

**Developer:** And the Claude Console?

**Administrator:** Google Cloud checks IAM access when someone clicks **Open Claude Console**, and only then redirects to `platform.claude.com`. Of the predefined roles, only `roles/claude.admin` on the project is let through, so `roles/claude.user` won't open it. If you had seen "Access blocked" on a Google page, the fix would belong to our Google Workspace or Cloud Identity administrator, who has to allow the Claude Console.

**Developer:** I wanted it for the workspace ID.

**Administrator:** Every caller needs that ID. I copied it from the Claude Console during setup and will send it to you.

**Developer:** The call succeeds now. Does it show in usage?

**Administrator:** The Usage page is still empty. Usage data can take a few minutes to appear in the Claude Console.